Testers of Chidi's task app for small bakeries say it feels sluggish whenever they ask for two things in one sentence. Tracing a request, he finds extra round trips: Claude asks for one reminder, waits for his server, and then asks for the next.

The Claude Academy course "Claude with Google Cloud's Vertex AI" addresses this with the batch tool pattern. Chidi defines `batch_tool`, a tool that accepts a list of other tool calls, and has his code execute the entries. When Claude uses it, the conversation shrinks to three parts: the user's request, one response from Claude containing the batch tool call, and one follow-up carrying all the results. Cutting the back-and-forth reduces latency and makes the application more efficient. The technique is a workaround that makes Claude much more likely to group related operations.